**Q: I just installed the ip-legal plugin and haven't set anything up. Can I hand `ip-clause-review` a contract right away and fill in my settings later?**

Not under the skill's instructions. The `ip-clause-review` skill in anthropics/claude-for-legal tells Claude to load the ip-legal practice profile, `~/.claude/plugins/config/claude-for-legal/ip-legal/CLAUDE.md`, before reading the agreement. If that file is missing or still contains placeholders, Claude is told to stop and send you to the setup interview, `/ip-legal:cold-start-interview`. The prompt the skill gives for placeholders reads: "Run `/ip-legal:cold-start-interview` first — I need to learn your practice profile before I can review IP clauses against it." Complete the interview, then run the review.